A genealogy site stores each API response as its own chat message. After claude-opus-5 refused halfway through a family history and a second model finished it, the saved conversation held two assistant replies, plus a broken fragment on screen.

Resumable Messages (beta on the Claude API, header `resumption-2026-10-08`) treats both responses as one turn. When the retry's `messages` ends in all the turn's complete blocks, the other model takes over, and its response opens with a `fallback` block. The site should add that response's `content` to the same `assistant` message that holds the earlier blocks.

The fragment is the incomplete block, which the new model never sees, so it comes off the display. The new model also restarts any refused text that no tool result follows. The earlier copy leaves the display but stays in `messages`.